Equal timestamps, an `in_force` state, and a paired status produce a row 1 Match when the Compliance API's daily Security posture check compares a stored activity with the endpoint response. In one sample first run, an `attested` activity with `accepted_risk` has the `created_at` `2026-10-20T15:04:00.220114Z`, and the response repeats that time as `attested_at`. The response status, `failed_check_accepted_risk`, pairs with `accepted_risk`, and `state` is `in_force`. The control in this example is `directory_sync_enabled`.